`client.Files` works without a beta header because the Claude Files API is out of beta. The one condition for C# is the package version: the Anthropic C# SDK must be 12.41.0 or later. Code written earlier that still sends `files-api-2025-04-14` should move off that header and call `client.Files` directly.

```csharp
using System.IO;
using Anthropic;
using Anthropic.Models.Files;

AnthropicClient client = new();

FileMetadata meta = await client.Files.Upload(new FileUploadParams
{
    File = File.OpenRead("doc.pdf"),
});
```